Client timeouts, streaming, and user-facing progress indicators are the three things to adjust before migrating to Claude Fable 5. The reason is turn length: hard requests can take many minutes at higher effort settings, and autonomous runs can last hours. It is also worth considering a restructured harness, the code that runs the model, so that it checks on runs asynchronously instead of blocking. Scheduled jobs are one way to do that.